**Q: My boss keeps asking "but what could go wrong with this supplier?" If I use the `/vendor-review` skill from Anthropic's Operations plugin, which dangers does it actually check?**

The risk assessment in that skill's evaluation framework covers five areas. It looks at the vendor's financial stability and at its security and compliance posture. It considers concentration risk, meaning dependency on a single vendor. It examines contract lock-in and exit terms. Finally, it covers business continuity and disaster recovery.

The `/vendor-review` skill is part of the Operations plugin in Anthropic's GitHub repository anthropics/knowledge-work-plugins, and the risk assessment sits in its framework next to the cost analysis, the performance metrics and a comparison matrix used when vendors are compared.